**Wait answers without a late result**

A wait answer is the `tool_result` that replies to Claude's `wait` call in Claude API async tools (supporting models only). When its message has no late result, meaning no later output from an async call, Anthropic recommends one of two strings:

* A call is left running: `No news. The wait ended after {seconds} seconds.`
* No call is left running: `No call is running.`

`{seconds}` is the number of whole seconds that you held the wait call, or `0` if you didn't hold it. The API doesn't check the wording.